A theater company's season-end script logs each removal as either "done" or "failed, untouched". One call to Anthropic's Compliance API, deleting a project in the new projects experience, returned 503 with nothing in `error.details.error_code`, and the script filed it under untouched.

Neither label fits. On project and file deletes in the new projects experience, a 503 with no error code means that the delete might have run in part or in full. The script needs a third state, "unknown", and should retry the call as it would after a timeout.

The absence of a code is the condition to check. A 503 with the code `deletion_not_run` and the header `x-should-retry: false`, or with the code `organization_data_location_unknown`, is a different case and is excluded from the ordinary backoff retry for server errors.